**Portable paths to a plugin's own files**

A slash command in a Claude Code plugin often needs something the plugin ships with it: a script to run, a template to follow or a configuration file to load. The examples in Anthropic's plugin-dev command-development skill keep such paths portable by starting each one with the same variable.

```markdown
!`bash ${CLAUDE_PLUGIN_ROOT}/scripts/run-tests.sh`
@${CLAUDE_PLUGIN_ROOT}/templates/api-documentation.md
@${CLAUDE_PLUGIN_ROOT}/config/$1-deploy.json
```

Here `!` with backticks executes a bash command and `@` references a file. The shared prefix in all three lines, ahead of `scripts/`, `templates/` and `config/`, is `${CLAUDE_PLUGIN_ROOT}`.